**Files the model wrote: do they belong on the example or on the turn in hillclimb `state.json`?**

On the turn. In the hillclimb state schema (v2), each transcript entry (`Turn`) has an optional `attachments` array of type `Attachment[]` for artifacts produced or consumed at that point in the conversation, such as written files or generated plots. The report renders them below that turn's content. The `attachments` array on an `Example` serves a different purpose: it holds input artifacts, which appear above the first user turn.

```json
{
  "role": "assistant",
  "content": "I saved the summary.",
  "attachments": [{ "kind": "text", "ref": "out/summary.txt" }]
}
```

Here `ref` is a path relative to the flow root.